A podcaster making a promo with Claude expects the usual recipe: synthesize the speech, clone a voice, then overlay lip movements. With the QuickDesign skill from the anthropics/claude-plugins-community repository, that recipe is off the table. The skill has retired chains of text-to-speech (TTS), voice cloning and lipsync, and its UGC video pipeline tells Claude: "Don't propose any TTS + voice-clone + lipsync chain — retired in this skill. Use `audio_urls` instead." The `audio_urls` input is the audio reference of Seedance 2.0 reference-to-video, set on the command line with `--reference-audio`. Seedance generates dialogue and lip sync inside each segment, and Segment 1's audio anchors the voice for the rest. That audio is extracted with this command:

```bash
quickdesign video extract-audio <seg1.mp4> -o <seg1-audio.mp3>
```

Each later segment is then a single Seedance API call.